Live agents need Agent Skills that stay fixed until a team decides to promote a change, while testers need the newest upload in order to check it. One setting cannot serve both groups. A finance team might therefore run the latest version of its audit preparation Skill in development and testing, and hold production on a specific, pinned version until the change is validated. This split by environment is the versioning strategy recommended for enterprises using Agent Skills with the Claude API.